**Q: How does the Claude Security plugin record it when a reviewer finds another way in after looking at a fix?**

It uses the `attack_paths` field of `patches.json`, the working record of the fix job in the Claude Security plugin for Claude Code. The field lists paths reported by a fresh `scan-researcher`, the reviewer who challenges the diff, each as `{kind, text}`. The `kind` is `opened` when the change created the path, `still_reachable` when the finding's exploit works by another route, or `set_aside` when the path is pre-existing and unrelated to the finding.

```json
{ "kind": "still_reachable", "text": "GET /thumb?name=../../etc/passwd reaches the same unconfined attachment_path helper through the thumbnail handler" }
```

A `patch_written` unit must include the field, as `[]` when there are none. Other units include it when paths were reported.